Show notes for a podcast network live in one text file per episode, and a developer let Claude tidy them through the Claude API. Her handler could read files and swap phrases. Then a producer asked for notes on a brand-new episode, and the handler had no branch for the request that came back.

The text editor tool (`str_replace_based_edit_tool`) has four commands, and because the tool runs client-side, her application needs code for every one of them:

- `view` shows a file's contents or lists a directory.
- `str_replace` swaps a specific string in a file for a new one.
- `create` makes a file.
- `insert` adds text at a specific line number.

Each request arrives as a `tool_use` content block whose `input` has a `command` field, so she dispatches on that value and adds the missing `create` and `insert` branches.